A merchant who wants Claude to show transactions, settlements, stores, POS support or PineAI workflows held in a Pine Labs One merchant account needs a link between Claude and that account. The connector that provides this link, working against the merchant's authenticated Pine Labs account, is Pine Labs One. In the Claude plugin marketplace its entry carries the name "Pinelabs one".